**`BetaDeletedFile` (Claude API)**

`BetaDeletedFile` is the object returned by Delete File (`DELETE /v1/files/{file_id}`), an endpoint in the Claude API's beta reference. It has two fields. The string `id` holds the ID of the file that was deleted. The optional `type` field names the deleted object type. For file deletion its value is always `"file_deleted"`, which is also the field's default.